In a chemistry tutoring app, answers appear word by word so that students are not left staring at a spinner. The developer also wants a different model to step in when a question gets refused, but worries that this means giving up the live text. She needs to record which model wrote each answer as well.

On Claude Platform, streaming can be combined with server-side fallback. Streaming means receiving the response progressively, and server-side fallback means that the switch to another model after a refusal happens on the server. With the two together, an application can do three things: show text as it streams, mark the point where another model takes over, and find the model that answered. The tutoring app can therefore keep its live display, put a divider at the handover, and store the answering model beside each reply.